**Q: Torn between Go and Rust for a new worker that calls Claude in Microsoft Foundry using Entra ID. What does each one pull in?**

Both languages have Foundry support in Anthropic's SDK, delivered differently. Go uses a `foundry` package path:

```bash
go get github.com/anthropics/anthropic-sdk-go/v2/foundry

# For Entra ID authentication
go get github.com/Azure/azure-sdk-for-go/sdk/azidentity
```

Rust turns on a `foundry` feature of the `anthropic` crate and adds `tokio`:

```bash
cargo add anthropic --features foundry
cargo add tokio --features macros,rt-multi-thread

# For Entra ID authentication
cargo add anyhow azure_core azure_identity
```

The final command in each block is there for Microsoft Entra ID authentication. In Go it installs the Azure Identity library alone, and in Rust it installs `azure_identity` together with `azure_core` and `anyhow`.